**Error when sending tools to an MCP client without tool support**

An error is mandatory when a Model Context Protocol (MCP) server sends a `sampling/createMessage` request defining tools or `toolChoice` to a client that hasn't declared support for tools in sampling. This MUST-level rule comes from the proposal SEP-1577 (created 2025-09-30), a finalized record that later versions of the MCP specification override where they differ. The declaration whose absence triggers the error is the capability `sampling { tools {} }`, found at `clientCapabilities.sampling.tools`.